**Claude Tag and GitHub repositories**

Claude Tag, which people address as `@Claude` in Slack, works with GitHub repositories in three ways. It reads code to answer questions in the thread where they were asked, it watches pull requests that a user names, and it hands changes back as draft pull requests. Its reach is set per channel: Claude Tag works only with the repositories an admin granted for the Slack channel the request comes from. It suits engineers and anyone else whose question a repository can answer.